An analyst at an energy company reports that a new Claude Desktop setting has not reached her laptop, although colleagues already have it. Ibrahim, the administrator, finds that she never approved a prompt, and that her laptop's settings server address was entered by hand.

Claude Desktop on third-party (3P) deployments labels some keys "Consent required". When a bootstrap server, the endpoint at `bootstrapUrl`, delivers a value for such a key, the value applies only after the user approves it, unless machine-scoped device management set that server's address. Her colleagues' machines got the address that way.

Ibrahim has several fixes. The analyst can approve the value. He can set the server's address through machine-scoped device management, or override the default with `trustBootstrapDelivery` (since version 1.26832.0). He can also move the value itself: one set in an MDM profile, the local configuration file or the Enterprise Admin Console needs no approval.